During a disk cleanup, a sysadmin emptied hidden folders in a service account's home directory. That night the automated code review failed with `stage=resumed`, and the log then showed `SESSION-FILE-CLEARED: next run reviews cold`. She wonders what she has to repair.

The job recovers by itself. The Claude Cookbook's `scheduled_review.py` (Claude Agent SDK for Python) prints that line, with exit code 1, when a resumed run fails with `subtype=error_during_execution`. The usual cause is a saved session that no longer resumes, most often because its transcript under `~/.claude/projects/` is gone, as happened here. On the next cycle the script reviews cold, meaning a full review without prior context, and rebuilds the baseline.

A transient connection failure produces the same marker, trading one cold rebuild for self-healing, so the line doesn't always mean that files were deleted. It needs no alert beyond the one for the failed run.